**Q: I want my Windows bot to notice when screen sharing starts in a Zoom meeting. Which header and callback should I be looking at?**

Open `meeting_sharing_interface.h`. According to the SDK architecture guide in the Zoom plugin of the anthropics/knowledge-work-plugins repository, that header is where the Zoom Windows Meeting SDK defines screen share detection. Its event interface, the class whose methods the SDK calls when something happens, is `IMeetingShareCtrlEvent`, and it declares a pure virtual callback named `onSharingStatus`:

```cpp
class IMeetingShareCtrlEvent {
    virtual void onSharingStatus(SharingStatus status, unsigned int userId) = 0;
};
```

The callback receives two arguments: a `SharingStatus` value and the user ID as an `unsigned int`. Because the method is pure virtual, your own listener class has to inherit the interface and supply the implementation.